**Planning a very large export**

An operations manager asks her team to pull two years of sensor readings out of Amazon Redshift, and the engineer wants to know the ceilings before writing anything.

The quotas of the Amazon Redshift Data API appear in the redshift-api skill reference of Anthropic's claude-tag-plugins repository:

- Active statements (`SUBMITTED` or `STARTED`) are limited to 500 per cluster or workgroup.
- A query string can be 100 KB.
- A result row can be 64 KB.
- Results are retained for 24 hours.
- A statement can run for 24 hours.
- `BatchExecuteStatement` takes up to 40 statements.
- A `ClientToken`, the idempotency key, holds for 8 hours.

The limit that matters most here is result size, capped at 500 MB after gzip compression. For larger results, the engineer either narrows the query with `LIMIT` or uses `UNLOAD` to S3. Whatever comes through the API has to be fetched within the 24-hour retention window.